A CI job has nobody present to answer permission prompts, so Claude Code can be set to reject calls that need approval and run the tools you listed in advance. This example pre-approves `npm test` and the `Read` tool:

```bash
claude -p "run the test suite" --permission-mode dontAsk --allowedTools "Bash(npm test)" "Read"
```

The mode behind this behavior is `dontAsk`. The CI runner's own isolation is sufficient. A settings file that specifies this mode has no effect on cloud sessions.